**Best time of day to schedule the GitHub Action where Claude debugs production errors?**

Consider off-peak hours. An automated debugging workflow with Claude is a GitHub Action that runs automatically every day, fetches the last 24 hours of CloudWatch logs with the AWS CLI, has Claude attempt fixes for the unique errors, and opens a pull request for review. Running it during off-peak hours is a suggestion to weigh when you set the schedule, not a requirement for the workflow to function.